Listing models and sending a message both use Claude API resources that are not in beta, so the Anthropic CLI (`ant`) expects no `beta:` in front of them. To send a message you supply a model, a token maximum and the message itself to the `create` action of `messages`:

```sh
ant messages create --model claude-opus-5-6 --max-tokens 1024 --message '{role: user, content: "Hello"}'
```

The models are listed with `ant models list`.